**Filling in a `.env` template for a Claude Platform on AWS app. Which variables, and are all of them always needed?**

Three variables configure the SDK clients. `ANTHROPIC_AWS_WORKSPACE_ID` holds your workspace ID, and `AWS_REGION` holds the AWS region of that workspace. The clients read both automatically:

```bash
# Replace these values with your workspace ID and its AWS region
export ANTHROPIC_AWS_WORKSPACE_ID='wrkspc_01AbCdEf23GhIj'
export AWS_REGION='us-west-2'
```

The third, `ANTHROPIC_AWS_API_KEY`, holds an API key generated in the AWS Console. It applies when you authenticate with a key instead of SigV4 request signing. The region and the key can also be passed when you create the client.